The `id` field of a `ProjectFile`, the object for a binary file in the Claude Compliance API's List project attachments response, is an opaque file identifier such as `claude_file_abcd`. Different rules apply in a project whose `is_coordinated` is true. There the `id` starts with `claude_proj_file_`, and every save of the file assigns it a new `id` and a new `created_at`. Once that has happened, the old `id` is not found.